**Practice problems: screenshot dimensions for Claude computer use**

The computer use tool on the Claude API lets Claude control a desktop from screenshots that your application returns. Claude Opus 4.7 and later models, including all that support `computer_toolset_20260801`, accept up to 2,576 pixels on the long edge and 4,784 visual tokens (about 3.75 megapixels). An image's visual token count is `⌈width / 28⌉ × ⌈height / 28⌉`.

**1. Does a 1366x768 screenshot fit on Claude Opus 4.7?**
Yes. It takes 49 × 28 = 1,372 visual tokens. This size and 1280x800 are the suggested displays for web applications, while 1024x768 or 1280x720 suit general desktop tasks.

**2. A 2000x1870 image has 3.74 megapixels. Does it fit on the same model?**
No. Rounding up gives 72 × 67 = 4,824 visual tokens, which is over 4,784. On this tier, size to the token limit and not to a pixel total.

**3. Would 1920x1080 fit a model that is earlier than Claude Opus 4.7?**
No. Earlier models stop at 1,568 pixels on the long edge and approximately 1.15 megapixels, and this image exceeds both.

**4. What changes when a request carries its 21st image?**
Above 20 images, every image faces a stricter limit on width and height. Screenshots of 1920x1080 or smaller satisfy it. Any that exceed it should be resized before they are first sent.

**5. Is the largest accepted resolution the best one?**
No. Avoid going above 1920x1080, to prevent performance issues, and scale coordinates accurately if you use a higher resolution. Encode screenshots as base64 PNG or JPEG, consider compressing large ones, and include relevant metadata such as a timestamp or display state.